**Replace your own CA** is the procedure for moving a Claude Enterprise MCP tunnel to a new certificate authority (CA) when you supplied a CA and its key. Use it only in that case, because its steps put the CA key in the deployment. The setup component issues each server certificate for 90 days, and it refuses a CA that expires sooner. Finish the replacement more than 90 days before your current CA's expiry date.